When an agent searches the web or retrieves a page with its built-in tools, the work happens on Anthropic's side and outside the sandbox, the isolated workspace used for commands and files. Hosting that sandbox yourself leaves this unchanged, and so does using an Anthropic-managed cloud environment. The Claude Managed Agents (beta) tools that behave this way are web search and web fetch.